Someone searching for guidance on giving Claude a role, on linking several prompts into a chain, or on structuring a prompt with XML does not need a separate source for each topic. Role prompting, prompt chaining and XML structuring are covered together with clarity, examples and thinking. The reference that holds all of these prompting techniques is Anthropic's "Prompting best practices," the recommended starting point for prompt engineering with Claude.